**Explainer: what an identity provider changes about Claude Enterprise member management**

An identity provider is the system that handles an organization's single sign-on (SSO) and, with SCIM, provisions its accounts. Connecting one to a Claude Enterprise organization alters how the Admin API's member endpoints behave in three ways.

*Roles.* Ordinarily, `POST /v1/organizations/users/{user_id}` sets a member's role to one of two values, `user` or `managed`. In the Python SDK the call is `client.organization.users.update(user_id, role="managed")`. Once the identity provider manages roles, through advanced SSO or advanced SCIM provisioning, role updates return 400.

*Removal.* Ordinarily, `DELETE /v1/organizations/users/{user_id}` removes the member, replies with `"type": "user_deleted"` and the member's `id`, and releases any purchased seat to the organization's pool. Under SCIM-managed membership the request returns 400, and the removal has to happen in the identity provider.

*Staying out.* Even a removal that succeeds may not last. When the person's identity provider account is still active, automatic provisioning can add them back the next time they sign in. An organization that requires single sign-on has a second way to block someone, which is to disable the account in the identity provider. New sign-ins then stop, although the person still shows up in the Claude Enterprise member list.

For code that handles these rejections, the user-management endpoints have no error format of their own. A 400 from a role update or a removal arrives in the standard Claude API error shape, so a handler already written for that shape can read it.